Output tokens can go up when the Claude API drops thinking blocks on Claude Fable 5.2 or Claude Mythos 5.2. The lasting remedy for a prefix check failure, which means something ahead of a thinking block was edited, is therefore to remove that edit from your code. Until then, a temporary measure avoids the 400 error: send the beta header `thinking-binding-controls-2026-08-01` with `thinking.block_binding.prefix_mismatch_behavior` set to `"drop_block"`.

```json
{
  "thinking": {
    "block_binding": { "prefix_mismatch_behavior": "drop_block" }
  }
}
```